`allow_package_managers` is a setting inside `networking` on a Claude Managed Agents (beta) cloud environment that permits outbound access to public package registries and code hosts. It must be `true` when the environment specifies `packages` and uses `limited` networking. Otherwise, the API rejects the request with a 400 error. This Python `config` argument satisfies the rule:

```python
config={
    "type": "cloud",
    "packages": {"pip": ["pandas"]},
    "networking": {"type": "limited", "allow_package_managers": True},
},
```